# Worked example: a Claude Code self-hosted runner dedicated to one monorepo

A team on an Enterprise plan runs Claude Code cloud sessions in a self-hosted environment, a public beta also offered on Team plans. The host already holds a clone of `acme/web`, most work happens in `services/api`, and a separate process rewrites the egress proxy token in a file. The relevant flags are these:

```bash
export HTTPS_PROXY=http://proxy.example.com:3128
claude self-hosted-runner \
  --capacity 1 \
  --repository-folder acme/web=/srv/clones/web \
  --start-dir acme/web=services/api \
  --proxy-authorization-file /run/proxy/token \
  --remove-session-state
```

`--repository-folder` reuses the pre-warmed checkout: the named folder serves as the clone of the repository. It works at `--capacity 1`, for a repository that no `checkout` hook prepares, on v2.1.328 or later. Repeat the flag for more repositories, or separate entries with commas in `SELF_HOSTED_RUNNER_REPOSITORY_FOLDER`.

`--start-dir` (v2.1.330 or later) takes effect when `acme/web` is the session's first repository, and has Claude start work in `services/api`. Loading of settings, hooks and MCP servers doesn't change. This flag also repeats, and `SELF_HOSTED_RUNNER_START_DIR` is comma-separated.

`--proxy-authorization-file` suits a token rotated in place, because the runner reads the file for every proxy connection and sends its trimmed contents as `Proxy-Authorization`. It needs v2.1.238 or later and `HTTPS_PROXY` or `HTTP_PROXY`, and it excludes `--proxy-authorization-command`.

`--remove-session-state` (v2.1.268 or later, off unless set) deletes the per-session directories under `<base-dir>/_sessions/` when a session ends on this runner, whether it succeeded or not. The cost is that failed or interrupted sessions keep no debug log on disk. Removal is best-effort, so a killed runner, or one that hits its drain deadline first, leaves the directories behind.

Using all four flags together requires Claude Code v2.1.330 or later.